The review-reputation skill in Anthropic's Small Business plugin has a rule about where Zoho Desk tickets are reported. Zoho Desk is the skill's optional support desk connector. Any open ticket there with priority High belongs in the Disputes and tickets count, and the skill says it should not appear only in the theme list.